Before registering his endpoint with Zoom, a backend developer at an events agency wants proof that his server answers the challenge that Zoom sends when a webhook URL is added or changed.

That challenge is CRC (Challenge-Response Check) validation. The webhook server example in the partner-built Zoom plugin tests it with a curl POST that imitates Zoom's request:

```bash
WEBHOOK_BASE_URL="http://YOUR_DEV_HOST:3000"

curl -X POST "$WEBHOOK_BASE_URL/webhook" \
  -H "Content-Type: application/json" \
  -d '{
    "event": "endpoint.url_validation",
    "payload": {
      "plainToken": "test_token_123"
    },
    "event_ts": 1654503849680
  }'
```

The body carries the event name `endpoint.url_validation`, a `plainToken` inside `payload`, and an `event_ts`. The expected response is JSON that repeats the same `plainToken` and adds an `encryptedToken`, the HMAC-SHA256 hash of the plain token made with the webhook secret:

```json
{
  "plainToken": "test_token_123",
  "encryptedToken": "..."
}
```